Consider an application pinned to a 0.x release of Anthropic's Python package whose maintainers want it on 1.x. The item being changed is the SDK package, and the jump crosses a major version. Anthropic covers this kind of move with a dedicated, authoritative list of changes, called an SDK major-version upgrade guide. For the Python case, the guide is found at `https://github.com/anthropics/anthropic-sdk-python/blob/main/MIGRATION.md`.